explanatory-output-style and learning-output-style are two official Claude Code plugins that serve learning. With explanatory-output-style, the key feature is educational insights about code choices. With learning-output-style, which is meant for interactive learning, the key feature is requesting contributions at decision points. The claude-automation-recommender skill recommends explanatory-output-style for learning or onboarding.